An application sometimes has to display its own message about a Claude refusal and also retry the benign request on a fallback model. That pair of steps is recommended when the refusal arrives with none of the named categories, such as `general_harms` or `cryptanalysis`. Claude API code that branches on the refusal category therefore needs a case for the value `null`.